When Claude Code costs rise and the cause is unclear, you need to see which skill, subagent, plugin, or MCP server consumed the usage. Users on Pro, Max, Ultra, Team, and Enterprise can get exactly that breakdown inside the session. Costly patterns are flagged as well, for example long context or repeated misses of the prompt cache, after any one of them exceeds 10% of usage. The command that shows this, and the first place to look, is `/usage`.